**Can someone give me a checklist for secrets with the Anthropic Terraform provider, from first apply through rotation?**

The beta provider takes secrets through write-only arguments, which need Terraform 1.11 or later.

1. Declare the variable as ephemeral:

```hcl
variable "secret_value" {
  type      = string
  ephemeral = true
}
```

2. Pass `var.secret_value` to the resource's write-only argument. You can recognize it by a name ending in `_wo`; the resource's Terraform Registry page gives the full name.
3. Set the matching `_wo_version` argument on the same resource.
4. To rotate, supply the new secret through the variable and change `_wo_version`.

The last step is the one to remember, since changing `_wo_version` is what sends the new value.